**Briefing for the account owner: how a private offer lowers a Claude Platform on AWS bill**

You are about to sign up on the **Claude Platform on AWS** service page in the AWS Console, and your company has negotiated pricing. Here is what happens to that pricing and where it can be lost.

*Where the terms come from.* Your Anthropic account representative provides the terms of a private offer.

*Where you accept it.* During sign-up the AWS Console checks whether a private offer is tied to your account and asks you to accept it in AWS Marketplace.

*When it starts to count.* Only usage after acceptance is discounted. Tokens consumed earlier can't be discounted later, so hold off on traffic until the offer is accepted.

*If you already have an Amazon Bedrock private offer.* Contact your Anthropic or AWS account representative before getting started, so that your discounts are applied correctly.

*What the discount looks like once it is active.* The platform invoices in Claude Consumption Units (CCUs), each fixed at $0.01 USD. A discount leaves that price alone and is applied when token usage is converted to CCUs. Take usage worth $1,000 at the prices in the API section of the Claude pricing page (claude.com/pricing#api). Undiscounted, it is metered as 100,000 CCU. Under a hypothetical 10 percent discount, $900 is owed and 90,000 CCU are metered. Had that usage occurred before acceptance, all 100,000 CCU would stand. Negotiated discounts on Claude in Microsoft Foundry also take the form of fewer CCUs metered.